A status line in a streaming application needs something brief to say about Claude's current activity. The thinking display setting of the Claude Messages API, which determines the text in `thinking_delta` events, has two beta values that fit different versions of this need. For nothing but the progress updates that some models write between tool calls, the value is `"updates"`. For short titles stating what Claude is working on, never more than one per delta, the value is `"titles"`.